**Q: When I update a memory store on Amazon Bedrock, do I only get a success flag, or does the store come back?**

The store comes back. For Claude Managed Agents on Amazon Bedrock, the beta call `POST /anthropic/v1/memory_stores/{memory_store_id}` returns a `BetaManagedAgentsBedrockMemoryStore` object, which represents a named container for agent memories.

Anthropic's sample 200 response includes these fields: `id`, `archived_at`, `backend`, `created_at`, `created_by`, `description`, `metadata`, `name`, `resource_arn`, `type` and `updated_at`. In it, `type` is `"memory_store"`, `archived_at` and `resource_arn` are both `null`, and `metadata` is an empty object. All three editable parameters, `name`, `description` and `metadata`, appear among those fields.